**Q: Akil NYC tools for agencies, oversight, campaigns?**

Akil — New York City, a Claude plugin marketplace listing that provides read-only access to NYC public records, includes these tools in those areas:

- `akil_311_complaints`
- `akil_agency_rules`
- `akil_agency_staffing`
- `akil_audit_history`
- `akil_bp_ulurp_recommendations`
- `akil_campaign_finance`
- `akil_campaign_bundlers`

Two of them carry "agency" in the name and two carry "campaign." Although several concern city agencies, Akil does not make official agency determinations. Its listing also cautions that getting no results does not prove that no records exist, which applies to an empty search for complaints or audits.